**Does the accumulator helper keep separate previews per event?**

*I ported our Claude Managed Agents preview code from Go to TypeScript and assumed the helpers were equivalent. Are they?*

They differ on one point. In the Managed Agents beta, every SDK's event-delta accumulator helper handles the content block `index`, which says which block a text fragment extends. Only the Go, Java, Ruby, and C# helpers also key the in-progress preview by the event's `id` (`ID` in C# and Go). The Python, TypeScript, and PHP helpers leave that map to you. So your TypeScript port needs its own map from event ID to preview, and each `event_delta` must be folded into the entry for the event it names in `event_id`.